An IT administrator named Gareth is writing sign-in instructions for engineers who will reach Claude through a public gateway address that Anthropic operates. He needs to know which command to put in the guide and which version of the tool to require.

The command is `/login` in Claude Code. Claude Code 2.1.206, released July 9, 2026, added support in `/login` for Anthropic-operated public gateway endpoints. That release note concerned public endpoints run by Anthropic specifically, which is the kind Gareth's engineers will use.

His guide needs two steps. First, each engineer confirms in a terminal that the installed version is 2.1.206 or later:

```
claude --version
```

Second, the engineer starts Claude Code and runs the sign-in command inside the session:

```
/login
```